Pull requests at an online grocery service pile up because the automated reviewer is slow, and engineers have learned to skim its comments since so many are false alarms. The platform team wants quick feedback when a change is opened and a deeper look afterwards.

Claude Opus 5 suits this design. It reviews code with high precision and recall: it finds real bugs at a high rate per pass, and its additional findings are mostly real issues rather than false positives. Its review accuracy also holds at lower settings of effort, the parameter that controls how much the model thinks. The team can therefore run a fast Claude Opus 5 pass at lower effort at review time, then schedule a more thorough pass on the same code later.